**Q: We track product usage in Amplitude and Mixpanel and run Matomo on the marketing site. My understanding is that one skill in Windsor.ai for Web Analytics reads all three. Correct?**

Correct. In the Windsor.ai for Web Analytics plugin for Claude, the product-analytics skill reads web and product analytics data through Windsor.ai from eight tools: Microsoft Clarity, Matomo, Plausible, Piwik PRO, Yandex Metrica, Adobe Analytics, Amplitude and Mixpanel. The data it reads includes visits, pageviews and sources. Google Analytics 4 is not among those eight, since the plugin gives it a separate skill named google-analytics-4.